For four rounds, the eval score of a Claude-powered board-game rules assistant has crept upward a little each time. The developer feels progress, yet the uncertainty ranges around those scores all overlap.

In the Claude API skill's hill-climbing workflow (`/claude-api hillclimb`), which repeatedly edits an app and rescores it on a fixed eval, this pattern likely signals a plateau. Point estimates that drift while intervals overlap mean the score has not moved outside noise, however much the numbers appear to climb.

The next step is to categorize before doing another content round. A fresh analyzer subagent buckets every remaining failure in the train split (the cases read while iterating) by root cause. Buckets include an artifact gap, where the model lacked a needed fact, grader disagreement, and harness or infrastructure errors. More content edits cannot move failures that the grader or harness causes.